**Claude Code configuration files on macOS, Linux, or WSL**

`~/.claude` and `~/.claude.json` hold Claude Code's user settings and state, while `.claude` and `.mcp.json` in a project directory hold project-specific settings. On macOS, Linux, or WSL, the following commands delete the settings and cached data:

```bash
# Remove user settings and state
rm -rf ~/.claude
rm ~/.claude.json

# Remove project-specific settings (run from your project directory)
rm -rf .claude
rm -f .mcp.json
```

Warning: this erases all settings, allowed tools, MCP server configurations, and session history.